**Materials to bring to a client review**

A single-page summary in Word or PDF format heads the set of materials for a client review meeting. With it come a table of performance against benchmarks, a pie chart comparing current allocation with target allocation, a set of recommended action items and the agenda for the meeting. Those five items are what the `client-review` skill specifies as its output. Anthropic publishes the skill in the meeting-prep-agent plugin of its anthropics/financial-services GitHub repository.